**How to finish cleanup after fixing a Claude Enterprise MCP tunnel domain or ID**

The setup component of a Claude Enterprise MCP tunnel saves the tunnel domain and ID the first time it runs. Once a wrong value has been corrected and deployed, one job remains: revoking credentials that are no longer used. An Owner (someone with the Owner or Primary Owner role) does the claude.ai work from **Organization settings > Tunnels**. On a research preview tunnel, the procedure applies only on release 3.0.0 or later.

Work through these five steps in order:

1. **Revoke the setup tokens you got for the correct tunnel.** This step is never optional. The Owner opens the correct tunnel's page and, under **Setup tokens**, revokes each one that isn't revoked yet. On Helm, also delete any Secret named `tunnel-setup`.
2. **Compare certificate authority (CA) fingerprints** between this install and the wrong tunnel's installs.
3. **Revoke credentials on the wrong tunnel.**
4. **Delete the old connect token Secret**, if you stored a new connect token on Helm.
5. **Restore Argo CD settings**, if Argo CD deploys the install.

Steps 2 and 3 depend on whether a second tunnel, called the wrong tunnel, played a part. Do them if any of the following happened:

- This install, or a host added to it, used the other tunnel's ID or tokens.
- Setup ran for the other tunnel.
- The other tunnel lists this install's CA.

If none of these is true, skip both and continue at step 4.

For step 5, recall what changed when the fix began: automated sync was turned off, because it deploys every edit immediately, and `setup.skip` was recorded and set to `false`. Put `setup.skip` back to the recorded value and turn automated sync on again.